**We run a Claude apps gateway and want each engineering team's usage to go to its own AWS account. Can one gateway do that, or do we need one per team?**

One gateway can do it. In `gateway.yaml`, the `upstreams` section lists where inference goes. Add one upstream per team, pointed at that team's AWS account or Google Cloud project, and give each one a `groups` list naming groups from your identity provider (IdP). An upstream with a `groups` list is reachable only by developers in one of those groups. The restriction covers both the first attempt and failover, so a request that fails on another upstream won't spill into a team's account unless the developer belongs to a listed group. Every gateway replica needs Claude Code v2.1.314 or later.